Updating a skill that already exists and creating one from scratch are both possible through a screen recording in Claude Cowork. A skill, in this setting, repeats the steps of a task and can be run again by Claude. Whether the goal is a new skill or a change to a current one, the feature that supports it is Record a skill.